A training coordinator at a law firm held a workshop on Claude skills on 14 April 2026 and wants to see which skills people used on the following day alone. The Claude API's Get Skill Usage endpoint (beta) answers this with its `date` query parameter, which selects a single day of skill usage:

```
GET /v1/organizations/analytics/skills?date=2026-04-15
```

The value is written as YYYY-MM-DD and is a UTC date, so the day may not line up with the office's local calendar day. It cannot be earlier than 2026-01-01. A request uses either `date` or `starting_date`, the parameter that opens a multi-day range, but not both, so the coordinator leaves `starting_date` out. The firm needs a Claude Enterprise plan and an API key with the `read:analytics` scope.